**SKILL.md**

SKILL.md is the instruction file that every Claude skill needs, and it explains the process the skill teaches. The top of the file holds the skill's name and what it does. Below that come clear instructions on how to do the task. When you ask Claude to create a skill through conversation, you describe your process and Claude structures it into proper instructions.